During a code review, Daniel notices that a junior colleague's endpoint receives several kinds of incoming calls, and he wants to confirm the checks run in a sensible order before approving it.

The basic webhook server example in the Zoom plugin, from Anthropic's knowledge-work-plugins repository, gives a reference order for its `/webhook` handler. It answers CRC (Challenge-Response Check) validation first, when the event is `endpoint.url_validation`, before any signature check. Every other event must pass signature verification, and an invalid signature gets a 401 "Unauthorized". Valid events go to `handleEvent(event, payload)`, and the handler then replies with status 200.

```javascript
app.post('/webhook', (req, res) => {
  const { event, payload } = req.body;

  if (event === 'endpoint.url_validation') {
    return handleCRC(req, res);
  }

  if (!verifySignature(req)) {
    console.error('Invalid signature');
    return res.status(401).send('Unauthorized');
  }

  handleEvent(event, payload);

  res.status(200).send();
});
```

Here `handleCRC` answers the challenge, `verifySignature` checks the HMAC, and `handleEvent` routes the event.